The GrowthBook MCP Server enables AI assistants to work with GrowthBook, an open source platform for feature flagging and experimentation. According to its Claude marketplace listing, it supports four kinds of work: creating feature flags, setting up A/B tests, analyzing experiment results, and managing the experimentation workflow. All of this is done directly from an AI coding assistant.